**Q: How does the agent pick which repo skill to use? Do I name it in my prompt?**

You don't have to. In Claude Managed Agents (beta), the agent uses skills automatically when they are relevant to the task. For each skill discovered in a mounted GitHub repository, the agent is given three things: the skill's name, its description, and its path inside the sandbox. Once a task matches a skill, the agent reads that skill's `SKILL.md`, along with any scripts and resources the skill ships.

Take a `release-process` skill whose folder contains `scripts/run_checks.sh`. The agent first knows the skill by its name, description, and path. When a release task comes up, it reads the `SKILL.md` and the bundled script.